`loadConfig()` is the example C++ function in the Zoom plugin's Linux transcription bot guide (anthropics/knowledge-work-plugins) that fills a `BotConfig` struct from environment variables. Each field comes from `getenv()` with a `?:` fallback. The `uint64_t` meeting number goes through `std::stoull`, and the two retry settings go through `atoi`.

```cpp
BotConfig loadConfig() {
    BotConfig cfg;
    cfg.client_id = getenv("ZOOM_CLIENT_ID") ?: "";
    cfg.client_secret = getenv("ZOOM_CLIENT_SECRET") ?: "";
    cfg.meeting_number = std::stoull(getenv("ZOOM_MEETING_NUMBER") ?: "0");
    cfg.meeting_password = getenv("ZOOM_MEETING_PASSWORD") ?: "";
    cfg.bot_name = getenv("BOT_NAME") ?: "Transcription Bot";
    cfg.join_retry_attempts = atoi(getenv("BOT_JOIN_RETRY_ATTEMPTS") ?: "5");
    cfg.join_retry_interval_ms = atoi(getenv("BOT_JOIN_RETRY_INTERVAL_MS") ?: "60000");
    return cfg;
}
```